Knowing where to focus at the start of the day is what Anthropic's business development team wants for its business development representatives (BDRs). To get there, the team has every account checked during the night for hiring intent, funding news and other warm signals. The workflow that does this checking runs in Claude Cowork, and it is the team's overnight account sweep.